**Can a regular customer just switch the model to `claude-mythos-5-2`?**

*I read that it's as capable as Claude Fable 5.2 and wanted to try it this afternoon.*

Only if your organization is verified. Claude Mythos 5.2 is restricted to organizations verified through Anthropic's verification programs, and the Cyber Verification Program is one example. There are two ways to request access: apply to the program that covers your use case, or contact your account team. For something to try today, Claude Fable 5.2 has the same capabilities and is available to all customers on the Claude API as `claude-fable-5-2`.